# Design note: how our MCP client treats `_meta` when a subscription closes

**Context.** Our client speaks Model Context Protocol (MCP) version 2026-07-28 and receives notifications over streams opened with `subscriptions/listen`. When a server ends such a stream gracefully, the result's `_meta` is a `SubscriptionsListenResultMetaObject`. That type builds on `ResultMetaObject`, adds the mandatory key `io.modelcontextprotocol/subscriptionId`, and remains bound by every key naming rule of `MetaObject`. Two of its keys matter to us, and we treat them differently.

**Decision 1: correlate on `io.modelcontextprotocol/subscriptionId`.** We record each stream under the JSON-RPC ID of the `subscriptions/listen` request that opened it. The key's value is that same ID, and it also matches the `id` of the closing response. Because the stream's notifications carry this key too, one lookup serves both notifications and the final result. A stream opened with the ID `"listen-1"` is closed by a result whose subscription ID is `"listen-1"`.

**Decision 2: log `io.modelcontextprotocol/serverInfo`, and do not act on it.** This key identifies the server software that produced the response, using the `Implementation` schema. When present it has `name` and `version`; any other field may be missing. Servers SHOULD send it on every response unless specifically configured otherwise, but it is optional, so our client accepts results without it.

The server reports this value about itself, and the protocol does not verify it. Its purposes are display, logging and debugging. Clients SHOULD NOT change their behavior because of it and SHOULD NOT base security decisions on it, so our code neither branches on the server name nor grants trust by it.